Harnessing AI responsibly is a purpose of Commonwealth Bank of Australia, and its technology chief said two things are central to it: Claude's advanced capabilities and Anthropic's commitment to safety. The bank also aims to become a global leader in AI innovation in banking, and he described the strategic partnership with Anthropic as foundational to that strategy and to the bank's success. The speaker was Rodrigo Castillo, the bank's Chief Technology Officer.